# Decision guide: where to set `attributionProject` for gateway spend logging

`attributionProject` is the Claude Code setting that names the group under which a Claude apps gateway logs a developer's tokens and cost. The value is a group that your identity provider (IdP) sends for its members. Logging by group requires Claude Code v2.1.327 or later on each gateway replica and on developers' machines, plus `billing_group_tag` in the gateway's `admin:` block. It leaves caps, pooled budgets, and routing as they are.

Wherever the key lives, the value must match the IdP's spelling, including letter case. With Microsoft Entra ID configured to send group Object IDs, the value is the group's Object ID.

**Choose a repository settings file** when work in one repository belongs to one group. Put this in `.claude/settings.json`:

```json
{
  "attributionProject": "payments"
}
```

It applies only once the developer trusts the folder. The key also works at any other Claude Code settings level.

**Choose a gateway policy** when the gateway should supply the group. Serve the `attributionProject` key in the policy. A policy created for this purpose can replace a developer's current policy or their endpoint-managed settings, so check what those developers have today before adding it.

**Use a policy's `code` key** when Claude Desktop's Code tab should count in the group's total. The order of work is:

1. Meet the conditions for applying `code` settings in the Code tab.
2. Place a setting, such as `attributionProject`, under a gateway policy's `code` key.
3. Rename every `cli` block to `code` in that same edit, so the gateway can start.

Even then, the total can be missing spend from Cowork, Chat, and other Code tab sessions.